An access token from the command `gcloud auth application-default print-access-token` serves as the bearer credential when a Managed Agents session is permanently deleted through `claude.googleapis.com`. The token goes in the `Authorization` header, next to a version header and a beta header:

```bash
-H 'anthropic-version: 2026-10-21' \
-H 'anthropic-beta: managed-agents-2026-04-01' \
-H "Authorization: Bearer $(gcloud auth application-default print-access-token)"
```

These are the three headers in the curl example for the Claude API's beta Delete Session endpoint on Google Cloud (Anthropic managed).